**We keep Bundle repo lists in a config file. Is it safe to push the file nightly?**

*Admins sometimes grant repos by hand in claude.ai too. Our job would only send what's in the file.*

Pushing the file blindly would delete those manual grants. Update Bundle Repositories in the Claude Tag API (beta, Claude Enterprise organizations only) accepts the write access list, the read-only list, or both. For any list that you send, it removes each entry that you omitted, and entries added in claude.ai get no protection.

Have the job do three things in order:

1. Call Get Bundle Repositories to read the current list.
2. Merge the entries that you want to keep into your own copy.
3. Send the merged list to Update Bundle Repositories.